Six tools appear under the Tools heading of one customer-data plugin's page in the Claude Marketplace: `whoami`, `search_tools`, `call_tool`, `activate_skill`, `list_custom_skills` and `load_custom_skill`. They are provided by Cora, the plugin whose listing describes querying customer data, preparing for meetings and running agents that do the work from within Claude.